The drug/biologic version of Section 6.1 in the clinical-trial-protocol skill, from Anthropic's anthropics/healthcare repository, starts by identifying the product: generic name, trade name if applicable, manufacturer and regulatory status. An FDA-approved drug lists its approved indications and approval date. An investigational drug lists its Investigational New Drug (IND) number, if known, and the status of the IND application. Formulation details come next: dosage form, strengths, active ingredients, excipients (inactive ingredients), appearance and packaging.